**Q: If a community skill declares its own long freshness window, I assume that beats whatever limit I set during Legal Builder Hub setup, since the author knows the material best?**

It doesn't. Under the freshness policy that the Legal Builder Hub cold-start interview writes into your profile, the tighter of two limits governs. One is the skill's own declaration, its `last_verified` date plus its `freshness_window`. The other is the threshold you set for that content category. Once the tighter one has passed, the skill-installer surfaces a warning before running the skill.

For example, with the default 6-month threshold for regulatory content, a skill that declares a longer window still triggers the warning once your 6 months are past. A skill with a shorter window triggers it earlier.